**Worked example: one email, one attachment, one CC**

This invented example follows the rules of the privilege-log-review skill in Anthropic's claude-for-legal litigation-legal plugin. The skill assigns each privilege log entry one of three states: ✅ (confidently privileged, no flag), ✅ + ⚠️ (uncertain, designation kept and flagged) or ❌ (confidently not privileged, removal recommended). In its entry-by-entry step, each line is identified by entry number and Bates number, the document's discovery identifier, shown here as a placeholder.

```
Entry 1 ([Bates]): ✅ Priv
Client email to outside counsel seeking legal advice; no third parties copied.

Entry 2 ([Bates]): ❌ Not priv (assessed)
Attached spreadsheet of sales numbers; independently non-privileged.

Entry 3 ([Bates]): ✅ Priv + ⚠️ Flag
Question: was the lawyer's CC a request for legal advice?
For: the email asks the lawyer to comment. Against: the subject is a business matter.
```

Entry 2 was attached to Entry 1, yet it gets its own call, because attachments are analyzed separately from their parent documents. An attachment that was not confidently ❌ would have kept its designation, with a flag if privilege turned on a subjective call.

Entry 3 shows the boundary of ❌. Business advice with a lawyer merely CC'd is not privileged, since copying legal does not create privilege. The other ❌ cases are no attorney involved anywhere, underlying facts (as opposed to communications about them), a copied third party clearly outside privilege, and non-privileged attachments. When one of these is close, as with a CC that might be a legal request or a third party who might be an agent, the entry is uncertain.

Entry 2 remains designated on the log. The skill tells Claude never to strip a designation silently on its own subjective call, so the ❌ and its reason wait for the attorney to act.